**How to close a coverage gap in reg-feed-watcher**

The `reg-feed-watcher` skill, part of the regulatory-legal plugin in anthropics/claude-for-legal, opens each pull with Step 0, a coverage check. These steps show how to act on it.

1. **Know what is compared.** The skill has Claude load the watchlist and feed configuration (along with the materiality threshold and any digest output path) from `~/.claude/plugins/config/claude-for-legal/regulatory-legal/CLAUDE.md`, then hold them against `references/source-catalog.md` in the skill's directory. That curated catalog lists RSS, JSON and HTML sources in five categories: US federal, US state, EU/UK, international and secondary/aggregator.

2. **Read the notice.** An obvious gap is flagged once, at the top of the digest, with an offer to suggest additions. The skill's example is a user who watches "EU regulators" but has only `edpb.europa.eu` configured, missing ICO, CNIL and DPC Ireland.

3. **Update the configuration.** Either edit CLAUDE.md directly or run:

```
/regulatory-legal:cold-start-interview --redo
```

4. **Find the feed identifier.** Federal Register API queries use agency slugs. The skill lists `federal-trade-commission` (FTC), `securities-and-exchange-commission` (SEC), `consumer-financial-protection-bureau` (CFPB), `labor-department` (DOL), `health-and-human-services-department` (HHS) and `federal-communications-commission` (FCC). California's CPPA is RSS only, at cppa.ca.gov/feed. For any other regulator, look up the slug at federalregister.gov/agencies or fall back to direct RSS.

5. **Or decline.** A user who explicitly says something like "skip state AGs for now" should have that respected. The skill tells Claude not to nag about the same gap repeatedly and to note the choice in CLAUDE.md so that it sticks.